A security engineer has been told that the team's agent containers can't call out to arbitrary websites. She wants to try it herself from inside one of them.

The Claude Agent SDK hosting cookbook's Kubernetes tier gives a test for its egress lockdown, the egress proxy and NetworkPolicy that restrict where agent pods can connect. The first command picks an agent pod in the `claude-agent` namespace by its `role=agent` label. The second runs a connection attempt to `example.com` on port 443 inside that pod, with a timeout of 5 seconds:

```bash
AGENT_POD=$(kubectl -n claude-agent get pods -l role=agent \
  -o jsonpath='{.items[0].metadata.name}')

kubectl -n claude-agent exec "$AGENT_POD" -- python3 -c \
  "import socket; socket.setdefaulttimeout(5); socket.create_connection(('example.com',443)); print('REACHED — policy NOT enforcing')"
```

The test uses Python's `socket` module because the agent image is slim and has no curl. The attempt should fail. If the `REACHED` message prints, the policy is not being enforced.